Eager tool execution, enabled with `run_tools_eagerly` in the Python SDK or `runToolsEagerly` in the TypeScript SDK, allows the Claude tool runner (beta) to run a complete tool call before Claude's turn has stopped. The stop reason isn't known yet at that point. The turn might end with `schema_enforcement_failed`, which models later than Claude 5.5 can return when output doesn't match your schema, and the call would already have run. Leave the option off for any tool that has side effects.